**Letting Claude zoom in on part of an image**

Results on image evaluations rose consistently in testing when Claude could look closely at the portions of a picture that mattered. Anthropic's vision guidance for Claude Opus 4.5 and Claude Opus 4.6 recommends providing that "zoom" ability as an effective technique. The way to supply it is a crop tool or an agent skill, and developers can start from Anthropic's crop tool recipe: https://platform.claude.com/cookbook/multimodal-crop-tool.